Giving Claude browser use costs roughly 6,600 input tokens per request in toolset overhead, which pays for the tool use system prompt and the definitions of the default member tools. Claude Sonnet 5 sits near 6,670 tokens and other supported models near 6,610. The total can move either way: down when members are switched off through `configs`, and up by around 880 tokens when all four optional members are on. Standard tool use pricing applies to these tokens, which come from declaring `browser_toolset_20260801`.